Judgment-based guidance can build up for each payer in the anthropics/healthcare fraud-detection skill with no edits to code. Anthropic's skill makes this possible by having its adjudicate and synthesize prompts read the directory `$CLAUDE_HEALTHCARE_DATA/fraud-detection/checks/`. A pattern that requires judgment, yet shows up often enough to be worth writing down, goes there as a markdown file. Such a file is called an adjudicate-time check.